**Odd one: I added a project tag filter with an empty entry, and the report is the same size as the unfiltered one. Is the filter being dropped?**

Check the tag key in that filter. In the Usage and Cost Analytics API's reports by project and project tag (beta, header `analytics-usage-cost-2026-08-24`), an empty entry on a tag key that your organization hasn't created matches all usage.

Compare the key with the tag's name on the tags page in claude.ai (`https://claude.ai/admin-settings/tags`) and correct it if they differ. An uncreated key produces the opposite symptom when the entry has a value: a value on a key that your organization hasn't created matches nothing, so no rows come back.